Marcus wrote a Claude Code hook that starts a second, non-interactive run to summarize each change. His main session authenticates with `CLAUDE_CODE_OAUTH_TOKEN` and works fine, yet the hook fails with `Not logged in`. He checked that the credential-stripping setting `CLAUDE_CODE_SUBPROCESS_ENV_SCRUB` was off and was puzzled that nothing changed.

The scrub isn't the cause. A `claude -p` run started inside a hook or a Bash command doesn't inherit `CLAUDE_CODE_OAUTH_TOKEN`, whether the scrub is on or off.

The fix is to give the nested run a credential of its own, such as `ANTHROPIC_API_KEY`, inside the hook or command:

```bash
export ANTHROPIC_API_KEY="<your key>"
claude -p "Summarize the latest change"
```

Marcus sets the key in the hook script itself, where the inner run can read it.